A freelance tester belongs to two Anthropic organizations: a client's, as an ordinary member, and her own, as owner. In a web-app fuzzing product built on the Claude API she opens the vendor's link, picks the client's organization, and is stopped by **Admin access needed**.

This is Anthropic's Verification Portal enforcing a role rule. An enrollment link connects a user profile, the vendor's record for one end customer, to an Anthropic organization, and only an admin or owner of that organization can link it.

She has two options. She can switch to an organization where she is an admin or owner. Otherwise, an admin or owner of the organization has to open the link, and the vendor should tell the customer so.

Vendors avoid this stop by sending the link to an admin or owner in the first place.